# Anatomy of a Python request that asks for progress updates

The call below uses the Anthropic Python SDK and the Messages API to get progress updates, the short notes that Claude writes between tool calls, from Claude Opus 5.5. The variables `tools` and `messages` hold the app's tool definitions and conversation.

```python
client = anthropic.Anthropic()

response = client.beta.messages.create(
    model="claude-opus-5-5",
    max_tokens=16000,
    thinking={"type": "adaptive", "display": "updates"},
    betas=["thinking-display-updates-2026-08-18"],
    system="Before each tool call, say what you found and what comes next.",
    tools=tools,
    messages=messages,
)
```

**`client.beta.messages.create` and `betas`.** The display setting is in beta. The `thinking-display-updates-2026-08-18` beta has to travel with each request, including the follow-up requests that carry tool results.

**`thinking`.** The `display` value `"updates"` treats two kinds of thinking block differently. Blocks that hold a progress update get their text filled in, and blocks that hold reasoning stay empty. An app can therefore show any thinking block that has text as a status line, and the reasoning remains hidden.

**`system`.** This sentence asks Claude Opus 5.5 for a note before each call. It is a request rather than a guarantee, because the model can skip an update or write a short remark as a text block.

**`messages`.** A request that returns a tool result has three parts in order: the user's question, an assistant message with Claude's earlier response, and a user message with the `tool_result` block. The assistant message must carry the earlier response whole. Any thinking blocks in it go back along with the `tool_use` block.